**What members outside every ordered group receive in Claude Code**

Some members of an organization may be in none of the RBAC (role-based access control) Groups listed in `rbac_group_order`. When Claude Code managed settings run in `rbac_groups` mode, those members get the default managed settings. The Claude API's beta Organization endpoints let a caller set or replace that default, or clear it by sending `null`:

```
POST /v1/organizations/claude_code/managed_settings/rbac_group_default
```

A `GET` on the identical path shows the default currently in place.